**Q: My build agent needs `unrestricted` networking, but it keeps wandering off into web searches. Must I lock down the whole Managed Agents environment to stop that?**

No. In Claude Managed Agents (beta), an environment with `unrestricted` networking doesn't limit `web_search` or `web_fetch`, and the same is true of self-hosted environments. The place to control those tools there is the agent toolset, which works per tool:

- `enabled: false` turns the tool off.
- `allowed_domains` / `blocked_domains` restrict the domains that the tool uses.

You could disable `web_search` and keep `web_fetch` restricted to a few domains, leaving the environment unchanged. These toolset controls work in both environment types, self-hosted or not. Only under `limited` networking does the environment's own `allowed_hosts` list also apply to the two tools.